**Why Rust has no old Files header to remove**

No release of the Anthropic Rust SDK sends `files-api-2025-04-14` from its beta Files namespace, since that behavior dates from 0.1.0, the first release. Java developers do have a version to check: the header was dropped there in 2.59.0. Apart from that, the two SDKs look alike. Each reaches the stable Files API with `client.files()` and beta Files features with `client.beta().files()`, where Rust names a beta through `.add_beta()` and Java through `.addBeta()`.